**Tutorial: handling a tool call from the beta Messages endpoint in C#**

Suppose a travel assistant on the Anthropic C# SDK (Anthropic 13.1.0) defines a forecast tool with a string argument `city` and an integer argument `days`, and sends its requests through `client.Beta.Messages.Create`. Handling the model's tool call takes two pieces of work: reading the arguments and recording the assistant turn.

Types come first. Message and block types in `Anthropic.Models.Beta.Messages` start with `Beta`, so the response is a `BetaMessage`, the tool call is a `BetaToolUseBlock`, a user turn is a `BetaUserMessageParam`, and all block param types follow the same pattern.

The arguments are held in `BetaToolUseBlock.Input`, declared as `IReadOnlyDictionary<string, JsonElement>`. Index it with the argument name, then call the `JsonElement` method that matches the expected type.

```csharp
using System.Linq;
using Anthropic.Models.Beta.Messages;

BetaMessage resp = await client.Beta.Messages.Create(betaParams);

foreach (BetaContentBlock block in resp.Content)
{
    if (block.TryPickToolUse(out BetaToolUseBlock? tu))
    {
        string city = tu.Input["city"].GetString()!;
        int days = tu.Input["days"].GetInt32();
        Console.WriteLine($"forecast for {city}, {days} days");
    }
}

messages.Add(new BetaAssistantMessageParam { Content = resp.Content.Select(b => new BetaContentBlockParam(b.Json)).ToList() });
```

The final statement puts the reply into the history. Passing the response blocks straight into the param does not compile, because `BetaContentBlock` (response side) is not assignable to `BetaContentBlockParam` (request side), and no `.ToParam()` method exists in C# to bridge them. Constructing each param from `b.Json` does the conversion and preserves any thinking or compaction blocks that accompany the tool call.